**`client.beta.sessions.events.send_` in the Anthropic Ruby SDK**

`send_` is the single method for posting events into a Claude Managed Agents (beta) session from Ruby. The trailing underscore is part of its name and keeps it from shadowing `Kernel#send`. The first argument is the session ID, and `events:` takes an array of hashes. Each hash's `type` says what it is, for instance `"user.message"`, `"user.tool_confirmation"` or `"user.custom_tool_result"`.

```ruby
client.beta.sessions.events.send_(
  session.id,
  events: [{
    type: "user.message",
    content: [{type: "text", text: "Summarize the repo README"}]
  }]
)
```